**Test plan: early returns from the Claude API server-side tool loop (Python)**

An application that enables server tools, such as `web_search` or `code_execution`, which Anthropic runs, should be tested against responses that arrive before the work is done. The function below belongs to the application and maps `stop_reason` to a next step.

```python
def next_step(stop_reason):
    if stop_reason == "pause_turn":
        return "resend conversation including paused response"
    if stop_reason == "tool_use":
        return "run client tools and return tool_result blocks"
    return "exit loop"

assert next_step("pause_turn").startswith("resend")
assert next_step("tool_use").startswith("run client tools")
assert next_step("end_turn") == "exit loop"
```

**Case 1: iteration cap.** The fixture has `stop_reason: "pause_turn"`. Claude was mid-task when the server loop reached its limit. Verify that the follow-up request contains the whole conversation plus the paused response, which is what lets Claude carry on from where it stopped, and that nothing is shown to the user as final.

**Case 2: mixed parallel calls.** The fixture has `stop_reason: "tool_use"`, one `tool_use` block for a client tool, and one `server_tool_use` block lacking any result block. This shape appears when Claude calls both kinds of tool in the same parallel group. Verify that the missing result raises no error: the server tool is pending, and the API runs it once the client results are submitted. Verify too that a `tool_result` is built only for the client call, because applications never construct one for a server tool.

**Case 3: other stop reasons.** `"end_turn"`, `"max_tokens"`, `"stop_sequence"` and `"refusal"` end the loop, with either a final answer or a stop that the application should handle.

Cases 1 and 2 both hand control back early but need different replies, so neither test substitutes for the other.